Telling the main agent "use a smaller model for the sorting step" had no effect in a customer feedback product: the helpers in its background jobs kept running on `claude-opus-5-6`.

In Claude Managed Agents (beta, header `managed-agents-2026-04-01`), helpers that a workflow defines itself are inline agents, and an inline agent uses the model of the agent that the session runs. A different model requires a real agent definition, listed in the `predefined_agents` list of `workflows`. In the Python SDK:

```python
sorter = client.beta.agents.create(
    name="sorter",
    model="claude-haiku-5-5",
)

lead_agent = client.beta.agents.create(
    name="lead",
    model="claude-opus-5-6",
    multiagent={
        "type": "multiagent_20261001",
        "workflows": {
            "type": "enabled",
            "predefined_agents": [{"type": "agent", "id": sorter.id}],
        },
    },
)
```

A workflow run, the server's background execution of the agent's program, can now use the sorter on `claude-haiku-5-5`, while inline agents stay on `claude-opus-5-6`. The `multiagent_20261001` type isn't available on Amazon Bedrock.